**Odd one: my MCP connector shows Draft in the Claude directory portal, but there's a note from Anthropic on it. Is it being reviewed or not? And how would a reviewer reach me?**

It isn't being reviewed right now. For an MCP connector submission to the Claude directory, **Draft** means nothing has been sent to Anthropic yet, and you act next. The note isn't a contradiction: a draft can carry a note from Anthropic if it was sent back and then saved again.

The status that means Anthropic is checking the listing is **In review**. At that stage Anthropic acts next, and a reviewer who needs anything emails your submission's primary contact, so that inbox is the one to watch.